A trader who finds a bug can report it without leaving the platform, and in most cases the fix lands within a day. Once that fix is live, the trader is asked whether it worked, and nearly all answer yes. Anthropic's customer case study on etoro describes this feedback loop as part of etoro Edge, the customisable desktop workspace that etoro launched for active traders.